**Claude Code works in the terminal but not in Claude Desktop**

Sometimes the `claude` command runs normally in a terminal while the **Code** tab of Claude Desktop shows authentication errors such as `Error 403: Forbidden`. When the CLI succeeds and Desktop fails, don't stop at closing the app's window. Quit the desktop app entirely, reopen it, and go through sign-in once more.